Going from an empty project to streamed agent output takes five moves with Claude Managed Agents (beta). First comes an Anthropic SDK install, such as `pip install anthropic` for Python. Next, the model, system prompt and tools are saved as an agent, and the sandbox configuration is saved as an environment. Their two IDs are passed together to create a session. Finally, the code opens the session's event stream, sends a user message and processes each event on arrival.